Patient visit notes are the input for a summarizer that a physical-therapy group is building on Claude Platform on AWS. The developer notices that the company already has a workspace with extra safeguards for its staff-scheduling helper, and reusing it looks like the cautious choice.

It is the wrong place for this data. That workspace uses Enterprise Frontier Safeguards (EFS), a beta offering that is not a HIPAA-eligible service and is not covered under a Business Associate Agreement (BAA). Protected health information (PHI), such as those notes, must not be sent to any workspace that uses EFS.

The summarizer belongs in a separate organization with HIPAA readiness turned on. HIPAA readiness needs a BAA with Anthropic, and that BAA has a side effect worth checking first: it rules out EFS on two other platforms. On Claude Platform on AWS, a BAA on its own doesn't block EFS.